Three questions get a written answer when a client matter in Anthropic's AI Governance plugin (ai-governance-legal, claude-for-legal repository) is marked heightened or clean-team instead of standard. Why does it carry that level? Who may see its files? Is reading across matter folders, called cross-matter context, allowed for it even when that option is on globally? The matter-workspace skill's `matter.md` template collects the answers under the heading "Notes on confidentiality".